**Three `claudeCode.*` settings for VS Code from 2.1.330**

Claude Code 2.1.330, released November 20, 2026, added three settings to Claude Code in VS Code. `claudeCode.escapeStopsClaude` governs the Escape key: turn it off and Escape does not stop Claude. `claudeCode.pinPrompt` lets your message scroll away instead of staying pinned. `claudeCode.contextUsageThreshold` decides when the context indicator shows.